**The command-development skill's case for good documentation**

The plugin-dev command-development skill, a guide to writing Claude Code slash commands, ends its documentation-patterns reference with an argument for the effort involved. In its words, "With good documentation, commands become self-service, reducing support burden and improving user experience." The statement follows the skill's pre-release documentation checklist and is the skill's own claim about the benefit of documenting commands well.